A Claude Office add-in manifest can deploy without any error and still be broken: if the model behind it has not been enabled, the failure is silent and appears only when a user sends their first message. To catch this ahead of rollout, the admin confirms a reply from Claude Opus 4.5, Claude Sonnet 4.5 or a newer model, and for Outlook from Claude Sonnet 5, Claude Opus 4.7 or newer. The `claude-for-msft-365-install` setup wizard runs this model check before its deploy step.